Three kinds of things flow from a pet-grooming salon's Rust back end to its scheduling agent: what the receptionist types, a yes or no when the agent pauses before acting, and the answer from the salon's own calendar lookup. The developer has started writing a struct for each.

For Claude Managed Agents (beta), the Rust SDK already has them as constructors on `BetaManagedAgentsEventParams`, in `anthropic::types::beta::sessions::events`. `user_message(text)` is a user turn. `user_tool_confirmation(id, decision)` answers a tool call that is paused for approval. `user_custom_tool_result(id, output)` returns the output of a custom tool, meaning one that your code runs.

```rust
use anthropic::types::beta::sessions::events::{
    BetaManagedAgentsEventParams as UserEvent,
    BetaManagedAgentsUserToolConfirmationResult as Decision,
};

let turn = UserEvent::user_message("Find a slot for a poodle on Friday");
let answer = UserEvent::user_tool_confirmation(&call.id, Decision::Deny);
let result = UserEvent::user_custom_tool_result(&call.id, output);
```

Here `call` is the tool-call event from the stream and `output` is a `String`. Each value is posted through `client.beta().sessions().events().send(...)`.